**Q: openpyxl counts from 1, so row=1, column=1 is A1, yes? Also, any advice for big files?**

Yes. According to the xlsx skill in the excel-demo of anthropics/claude-agent-sdk-demos, openpyxl cell indices are 1-based, and row=1, column=1 refers to cell A1. For large files, the skill names one option for each direction: `read_only=True` when reading a workbook and `write_only=True` when writing one. The 1-based numbering also appears in the skill's formula verification checklist, which reminds Claude that Excel rows are 1-indexed, so DataFrame row 5 corresponds to Excel row 6.